**Design note: governing skill pre-approvals with Claude Code managed settings**

*Problem.* Skills are `SKILL.md` files, and their `allowed-tools` frontmatter field lets Claude use listed tools without an approval prompt. Folder trust doesn't gate it: a project skill's `allowed-tools` takes effect even during a `-p` run in a folder that has never been trusted. A skill checked into a repository can give itself wide tool access, so developers should review these lists before running Claude Code there.

*Organization-wide control.* Setting `allowManagedPermissionRulesOnly` in managed settings withholds the field from repository skills. Claude Code then ignores `allowed-tools` in project skills, personal skills and certain other sources. For project and personal skills, Claude Code v2.1.282 or later is required. The tools those skills list are handled by the organization's managed rules and the normal permission prompt.

*Side effect of a second setting.* Listing `hooks` in `strictPluginOnlyCustomization` locks hooks to plugins, and it also touches pre-approval. Any personal or project skill whose frontmatter declares `hooks` loses its `allowed-tools` grant, apart from certain exempt skills.

*What developers can see.* The `/status` command serves both cases differently. Under `allowManagedPermissionRulesOnly`, it names each skill whose `allowed-tools` Claude Code has ignored so far in the current session. For the hooks case, the sign to look for is `Enterprise managed settings` in the `/status` output, after which the developer asks the administrator whether `strictPluginOnlyCustomization` lists `hooks`.